**Our researchers started using Claude Science, and I've been asked how often they launch remote compute jobs. Can I pull that per person?**

Yes. List User Activity (`GET /v1/organizations/analytics/users`) returns a `science_metrics` object on each row; the endpoint needs a Claude Enterprise plan and an API key with the `read:analytics` scope. The field you want is `remote_compute_job_count`, the number of remote compute jobs launched from Claude Science sessions. Alongside it are `delegation_count` (handoffs to a specialized agent), `message_count`, `skills_used_count` (total skill invocations) and `distinct_session_count`. That session count is approximate over a date range, with a typical error under 2%, and is null on aggregated rows where it cannot be computed.